Attendance figures matter to Arjun, a data engineer at a corporate training firm. He is adding more queue readers to handle Zoom events and wonders how to stop two of them from updating the same meeting's record.

The Zoom plugin's distributed meeting fallback reference (`partner-built/zoom-plugin` in `anthropics/knowledge-work-plugins`) recommends partitioning the streams. Both the command stream, which carries requests to create or update meetings, and the event stream, which carries webhook events, should be partitioned by `meetingId` or `hostUserId`. The stated purpose is that all updates for one meeting land on the same consumer shard, meaning the same slice of queue consumers.

Arjun therefore picks one of the two fields as his partition key. With `meetingId`, events such as `meeting.started`, `meeting.participant_joined` and `meeting.ended` for a given meeting reach a single shard. With `hostUserId`, messages are grouped by the meeting's host.